Sofia's company makes booking software for gyms, and its hostnames are scattered: the login identity is `https://www.example.com`, while tokens come from `https://api.example.com/token`. She wants fitness chains to connect their staff to her Claude connector without consent screens, and she wonders whether everything has to move onto one host.

It doesn't. Enterprise Managed Auth, the Claude Team and Enterprise feature that exchanges a signed identity assertion for an access token, sets two conditions on these values in the authorization server metadata:

- `issuer` matches the URL Claude fetched the metadata from, following RFC 8414 section 3.3.
- `token_endpoint` is on the same registrable domain as `issuer`.

Sofia's pair passes the second condition, because `www.example.com` and `api.example.com` share `example.com`. She still has to check the first. A server behind an MCP tunnel faces a further rule: both values must use a hostname on the connector's tunnel domain.